**Zoom chatbot: `bot_notification` covers both plain messages and commands, right?**

That's correct. The webhook events reference in the Team Chat skill of the partner-built Zoom plugin, which is kept in Anthropic's knowledge-work-plugins GitHub repository, describes the Zoom Chatbot API event `bot_notification` with the words "user messages your bot or triggers a command". One event type therefore covers two user actions: sending the bot a message and triggering a command. Button clicks and form submissions are listed under other names in the same reference, namely `interactive_message_actions` for a click and `chat_message.submit` for a submitted form.